For creating a Vuetify Bin, a vtfy.link short URL or a Playground demo, an agent has `create_vuetify_bin`, `create_vuetify_link` and `create_vuetify_playground`; such creation relies on Vuetify One OAuth. Retrieval tools in the same area are `get_all_bins`, `get_all_links`, `get_all_playgrounds`, `get_bin` and `get_playground`, and bug reports have `create_bug_report`. The Model Context Protocol server that offers these tools is Vuetify MCP, listed on the Claude marketplace.